A wildlife camera service uses Claude to flag photo captions that mention protected nesting birds. Its eval began with a simple `true` or `false` per case. The developer now wants three quality measures and plans to save them as new top-level fields.

That plan fails in the `/claude-api build-eval` layout, because the report adapter reads per-case scores from `grade` and nowhere else on a `results.jsonl` row. `grade` may be a bool, a number or a `{metric_id: number}` dict. Judge rubrics can add an optional `explanation: {metric_id: str}` sibling.

Once several metrics are declared under `metrics` in `_state.json`, only the dict form works, and the runner must fill every id on every case. A bare bool or number makes every metric column show dashes.

```json
{"grade": {"precision": 1.0, "recall": 1.0, "specificity": 0.0}}
```